One shortened call path repairs TypeScript code for the Claude API that still caches prompts the old way. The outdated form, common in older examples and in code that predates an SDK upgrade, looks like this:

```typescript
client.beta.promptCaching.messages.create(/* ... */);
```

The current form drops `beta.promptCaching`:

```typescript
client.messages.create(/* ... */);
```

The symptom that typically signals the need for this change to prompt caching code is `TypeError: Cannot read properties of undefined (reading 'messages')`.